A developer at a large hotel chain has built a service on the Claude API that drafts replies to guest reviews. It has been running on a manager's corporate card, with expense reports filed afterward, and the finance team would rather receive a bill through its usual accounts payable process.

Enterprise customers of the Claude API aren't limited to cards. They can arrange invoicing and other payment methods, whereas standard accounts pay with major credit cards managed on the Claude Console's Billing page (`platform.claude.com/spending/billing`). Invoicing fits this team because it replaces the card and expense report workaround with the bill that finance asked for. To discuss enterprise pricing options, which include custom terms, volume discounts, custom rate limits, and dedicated support, the team can email sales@anthropic.com or contact sales from the Claude Console. All payments are in USD.